Delivering transactional and marketing emails at scale is the job claimed by Resend, an email service with a connector listed in the Claude marketplace. Its pitch centers on where messages land: by Resend's own account, it is the best way to get mail in front of humans rather than into spam folders. The intended audience is stated in the three-word tagline that Resend uses for itself, "Email for developers."